The network team at a cruise line issues a service login for its outbound gateway, and a developer linking Claude to the excursion tools considers the familiar shortcut of embedding it in the address. For a Claude Enterprise MCP tunnel deployed with Helm, keep it out.

The forward proxy's address is passed as `HTTPS_PROXY` in `values.yaml`, and it gets stored in two places: the pod spec and the Helm history. A login written into the address would be stored with it. The value should hold the bare address:

```yaml
tunnel:
  client:
    extraEnv:
      - {name: HTTPS_PROXY, value: "http://proxy.example.corp:3128"}
```

The same applies to the entry under `setup.extraEnv`. When a forward proxy requires credentials, the preferred route is a rule on that proxy that admits the tunnel stack without them, so the developer takes that request to the network team.